A QA engineer at a fintech startup must test a role-listing screen offline and needs realistic fake data. Her first mock uses invented field names such as "name" and "kind", which would let broken code pass.

A fixture should copy the shape that the Claude API's List RBAC Roles endpoint (`GET /v1/organizations/rbac_roles`, Claude Enterprise organizations only) returns inside its `data` array. An example role looks like this:

```json
{
  "id": "rbac_role_016J8xVtKpDq3Wy9ZmN2hR4s",
  "created_at": "2024-10-30T23:58:27.427722Z",
  "display_name": "Project Editor",
  "source": {
    "type": "built_in"
  },
  "type": "rbac_role",
  "updated_at": "2024-10-30T23:58:27.427722Z"
}
```

Here `source` is a nested object, and `built_in` marks a role that Anthropic provisions. Her tests look roles up by `id` rather than by "Project Editor", since Anthropic may change the `display_name` of a built-in role.